**Caching in three Claude API features**

The word "cache" comes up in several parts of the Claude API, and it does not always refer to the same thing. Structured Outputs, Context Editing and Message Threads each have their own relationship to caching.

Structured Outputs is the feature that holds a response to a schema. A developer turns to it through `output_config.format`, and the schema is enforced on the output. The feature involves grammar compilation, and caching applies to it in that setting. Anyone studying Structured Outputs therefore has three subjects to learn together: how to write `output_config.format`, how the schema is enforced, and how grammar compilation and its caching work.

Context Editing relates to the prompt cache. This feature clears content from the context according to thresholds that the developer configures. It also has a minimum-to-clear setting. Using Context Editing has an effect on the prompt cache, so a team that depends on prompt caching should weigh that effect when it picks its thresholds and its minimum.

Message Threads is the third case. A thread is used through the `thread` field, which comes with rules of its own, and `cache_control` can be used on a thread. Threads carry a restriction that matters at design time: some features are unsupported with them. A developer should confirm that every other feature the application needs is supported with threads before adopting the `thread` field.

The practical distinction is between grammar caching, which belongs to `output_config.format`, the prompt cache, which Context Editing affects, and `cache_control`, which is available on a thread.